Gateway logs at a courier company show the label `X-Environment: staging` on requests that nobody meant to tag, including some from Claude Code. Earlier that day, a developer had run `export ANTHROPIC_CUSTOM_HEADERS=...` to label a few calls from `ant`, the Claude API's CLI.

That variable adds custom HTTP headers to requests, and `ant` is not its only reader. Once it is exported, other programs in the same terminal that read it send those headers as well, among them Claude Code and programs that use the SDK.

Setting the variable on the command line itself limits it to a single invocation:

```bash
unset ANTHROPIC_CUSTOM_HEADERS
ANTHROPIC_CUSTOM_HEADERS="X-Environment: staging" ant models list
```

In `ant`, the variable requires the latest version, and it is ignored on Claude Models on Google Cloud (Anthropic managed).